An email that looks like a support reply reaches a developer at a model-train layout designer. It offers an "updated" name to put in the AWS policy for the company's encryption key, which he is about to connect to a Claude workspace.

He should ignore it. For customer-managed encryption keys (CMEK) on Claude Platform on AWS, the key policy grants access to an AWS service principal, and the principal's name must come from Anthropic's published documentation, never from an email or a chat message. The published name is `aws-external-anthropic.amazonaws.com`, and it goes in the policy like this:

```json
"Principal": {
  "Service": "aws-external-anthropic.amazonaws.com"
}
```

Whoever is named in that block receives access to the key, so he checks the string character by character in both of the policy's service principal statements.